**Is it true you can hand work to Claude Code from Slack? When did that happen?**

Yes. On December 8, 2025, Anthropic introduced the ability to delegate tasks to Claude Code directly from Slack. It was released in beta, as a research preview. The purpose Anthropic gave was to make it easy to move context from Slack conversations into coding sessions. Someone reading a bug report or a request for a code fix in a Slack thread can pass that task to Claude Code from Slack itself, and the conversation around the request is carried into the coding session that Claude starts.